A cautious principal investigator is happy to hand off routine data cleanup but wants to steer every decision on her most important experiment. She worries that adopting an AI agent means giving up control everywhere.

Biomni does not force a single setting. The biomedical AI agent, built by Stanford researchers on Claude, is designed with what Anthropic's case study calls flexible autonomy. Scientists choose how much control they retain, along a range that runs from co-pilot mode to fully automated execution. The choice depends on the task and on the scientist's preferences. She could let Biomni run the routine cleanup with full automation and keep it in co-pilot mode for the experiment she wants to direct herself.